Ngozi is reviewing a pull request for a shipping tool whose arguments get mirrored into HTTP headers. One header name is blank, one has a trailing line break from a template, and two are spelled `Region` and `region`. She wants to know which of these are real errors.

All three are. The Model Context Protocol (MCP), specification version 2026-07-28, constrains the value of `x-mcp-header`, the `inputSchema` annotation that names an `Mcp-Param-{name}` header on the Streamable HTTP transport. The value:

- MUST NOT be empty;
- MUST follow HTTP field-name token syntax (`1*tchar`, RFC 9110 Section 5.1);
- MUST NOT include control characters, carriage return (`\r`) and line feed (`\n`) among them;
- MUST be unique among the `x-mcp-header` values in that `inputSchema`, ignoring case.

`Region` and `region` clash under the last rule. Streamable HTTP clients MUST reject a tool that breaks any of these.